Sandboxes can be cut off when the egress gateway runs out of memory after a Kubernetes upgrade of self-hosted Claude Managed Agents from 0.17.0 or earlier. The gateway needs a limit of `1Gi`. Deployments upgraded with `--reuse-values`, and those whose sandbox values file specifies a smaller limit, have to set that value explicitly in `egress.gateway.resources.limits.memory`.